Three colleagues want Claude's help on something together, and no Slack channel exists for the work. The surface that fits is a group DM with Claude Tag, Claude working inside Slack. In that conversation Claude reaches external systems through the connections an admin configured for the workspace and the organization, and its actions are credited to the agent's own accounts, not to any of the people in the message.